**One command to get Claude into a C# solution?**

*I've been asked to prototype a Claude feature by Friday and I live in .NET. What do I add to the project, and could my target framework be a blocker?*

Add the Anthropic C# SDK, published on NuGet under the name `Anthropic`:

```bash
dotnet add package Anthropic
```

It gives C# applications convenient access to the Claude API, and it includes `IChatClient` integration. On the framework side, the library requires .NET Standard 2.0 or later, so check your project against that floor. Look at the version you receive, too: `Anthropic` is Anthropic's official SDK from version 10 on, while 3.X and below under that name were the community-built tryAGI SDK.